# Letter to a new teammate: why our form builder meets Claude API 429s and 529s

Welcome to the team. Our product lets each customer design a form, and we turn every form into its own JSON output schema for structured outputs on the Claude API. That means many different schemas, so learn these errors early.

The API compiles JSON output schemas, and our organization has a share of the time for that work. When we exhaust it, we get a 429 with the error code `schema_compilation_rate_limit_exceeded`. We can retry later or send fewer different schemas, which is why we merge identical forms into one schema.

Don't assume that every 429 `rate_limit_error` is this one. Schema compilation is one of five causes. The others are an ordinary rate limit, the monthly spend cap of our usage tier, a spend limit on the Claude Code workspace, and a sharp jump in usage, which can trip ramp limits while we are still under our rate limits.

Schemas can also be behind a 529 `overloaded_error`. That status may mean that the API can't compile our schema at this moment, and a later retry is the answer. It may equally have nothing to do with us, since a temporary overload can occur when traffic is high across all users.

The last trap is our live preview, which streams over server-sent events (SSE). An error can show up there after the API has already returned 200, so our handlers for HTTP statuses never run for it. The SDK leaves errors in a stream unretried, so the preview code catches them itself and decides what the customer sees.